Safe calls proceed, high-risk calls are refused, and calls that the server cannot decide on are held for you. That three-way split is how Claude Managed Agents (beta) handles tool calls when the server does the evaluating. A permitted call behaves as though its policy were `always_allow`, and a held call behaves as though it were `always_ask`, pausing until you respond. The permission policy with these three outcomes is named `auto`.